A developer who is counting tokens for a form check has two routes on Claude Platform. Claude can generate the checking code during the task, or it can execute a program that already exists on the filesystem. The second route is far more token-efficient, because the program's source never enters Claude's context window and only the result does, whether that is a specific error message or the words "Validation passed". Agent Skills provide this route through bundled scripts, and `validate_form.py` is one example.